A support bot that sends Claude the same long instructions on every call is a candidate for caching, and it can still cache when it runs through Amazon Bedrock's `bedrock-runtime` endpoint. The condition is that the developer marks the cache points in the request instead of relying on one request-wide switch. Those markers are called explicit cache breakpoints. They are needed because the switch, the top-level `cache_control` field for automatic prompt caching, is among the features this endpoint leaves out.